An immunology postdoc asks an AI how to improve her flow cytometry panel and gets advice that could have come from any introductory handout. The next morning she explains her project in detail, gets better help, and then has to explain it all again in a new session.

AI Fluency for Scientists (beta), a Claude Academy course, names the cause: AIs tend to give generic answers unless they have context about your work. Its section "Give AI the context and goals it needs" shows what an AI must know to be helpful and how to make that context persist between sessions. She would give Claude her research, her methods and her goals, kept in files in a folder Claude sets up. By the section's end she has an AI that already knows her work, plus five experiments to try with it.